`CLAUDE_CODE_DISABLE_NONESSENTIAL_TRAFFIC` blocks two kinds of `$.http.fetch` request in Claude Code: those from mods built into Claude Code, and any that carry the session's Anthropic credentials. Apart from that second case, a mod (a plugin that runs code inside Claude Code) installed by an organization or by its users can still make `$.http.fetch` requests while the variable is set. The behavior was broader before v2.1.288, when the variable stopped the `$.http.fetch` requests of every mod.